A restaurant chain uses an MCP tunnel in Claude Enterprise so that Claude can reach its menu and supplier MCP servers. An Owner has just revoked a leaked connect token, and the engineer drafting the incident timeline wants to record that moment as the end of all access.

The revoke time is accurate only for new connections. A revoked connect token can't open new ones, but connections already open with it take longer to close:

| Condition | Open connections end |
|---|---|
| Normally | Within about 5 minutes |
| During an outage of Anthropic's token check | Within 1 hour |

The timeline should allow for that window. It shouldn't delay the response, though. After a successful revoke, continue without waiting for open connections to end: check the tunnel's certificates and tokens, then deploy new connect tokens to each cluster or host that used the leaked one.